An IT administrator named Tomas wants his onboarding service, written in Go, to push a Claude Code configuration for the contractors' access group each time the policy file in his repository changes.

The Anthropic Go SDK covers this with the beta method `RBACGroups.Set`, which sets the Claude Code managed settings of one RBAC (role-based access control) group. It takes a context, the group's ID as a string and a params struct. With `client` as the SDK client and `ctx` as a `context.Context`:

```go
var params anthropic.BetaOrganizationClaudeCodeManagedSettingRBACGroupSetParams
// fill params before calling
settings, err := client.Beta.Organization.ClaudeCode.ManagedSettings.RBACGroups.Set(ctx, rbacGroupID, params)
```

The call sends POST /v1/organizations/claude_code/managed_settings/rbac_groups/{rbac_group_id}. On success, `settings` is a `*anthropic.BetaClaudeCodeRBACGroupManagedSettings`. Each call addresses a single group, so Tomas passes the contractors' group ID.